An invoice-checking script at a trail-map publisher recomputes what each month's Claude usage should cost. It matches the Claude API bill, but the developer can't tell which formula to use for the trail-description jobs that run through Amazon Bedrock in a US region.

The script's current rule comes from Claude API data residency pricing, where `inference_geo: "us"` requests US-only inference at 1.1x the standard rate on Claude 4.6 and later models. That rule doesn't cover Bedrock. Amazon Bedrock and Claude Models on Google Cloud (Google managed) are partner-operated and have their own regional pricing. On both, `inference_geo` is not applicable, because the endpoint URL or inference profile determines the region.

The script needs a separate branch using each partner's regional prices. Claude Models on Google Cloud (Anthropic managed) is a different offering, and it does follow the 1.1x pricing.